**New here: is "Voice dictation is turned off by your organization" something I misconfigured?**

*I just started using Claude Code in VS Code at work and wanted to speak my prompts. I assumed I'd missed a setting somewhere.*

The wording points at your organization: it says the organization has turned voice dictation off. When Claude Code in VS Code shows `Voice dictation is turned off by your organization`, ask your administrator whether voice dictation is available for your organization.

Don't confuse it with the messages that begin with `Dictation error:` and mention the speech service, such as `Dictation error: Couldn't connect to the speech service`. Those are diagnosed by running **Claude Code: Show Logs** and searching for `Speech-to-text`. Yours is a question for the administrator.